Two growing guides match a customer's question on a seed catalogue's website, and the shop's Python backend currently glues them into one long string. Claude's answer then carries no record of which guide said what.

The Claude Messages API accepts each guide as a `search_result` block inside the user message. With the Python SDK, import `SearchResultBlockParam` and `TextBlockParam` from `anthropic.types`, list one or more results in `content`, and follow them with a text block carrying the question:

```python
from anthropic import Anthropic
from anthropic.types import TextBlockParam, SearchResultBlockParam

client = Anthropic()

response = client.messages.create(
    model="claude-opus-5-6",
    max_tokens=1024,
    messages=[
        {
            "role": "user",
            "content": [
                SearchResultBlockParam(
                    type="search_result",
                    source="kb://guide-tomatoes",
                    title="Growing Tomatoes",
                    content=[TextBlockParam(type="text", text="Sow indoors in early spring.")],
                    citations={"enabled": True},
                ),
                SearchResultBlockParam(
                    type="search_result",
                    source="kb://guide-basil",
                    title="Growing Basil",
                    content=[TextBlockParam(type="text", text="Plant out after the last frost.")],
                    citations={"enabled": True},
                ),
                TextBlockParam(type="text", text="When do I start tomatoes and basil?"),
            ],
        }
    ],
)

print(response)
```

Citations are off by default, so `citations={"enabled": True}` matters, and every result in the request must use the same setting.